Providing "a free and open framework in which fonts may be shared and improved in partnership with others" is one of three aims, alongside backing the font creation work of academic and linguistic communities and stimulating collaborative font projects around the world. These aims are set out in the preamble of the SIL Open Font License Version 1.1, whose text Anthropic includes in the third-party notices of its anthropics/skills GitHub repository.